**Questions about the event counts in an axt-verify report**

These answers cover `axt-verify`, Anthropic's verifier for the Access Transparency transparency log (in beta on Claude Platform).

*What does the report contain?* It shows your log's origin string, the tree size and root hash of the checkpoint (the signed commitment to the log's entries) that it verified, and the tree size where the append-only check began. It then counts events as Verified, Pending, Not logged or Failed. Adding `--json` yields that report as one JSON object per line.

*What does Verified prove?* A leaf, meaning a log entry rebuilt from the event you were served, is committed at that event's index in the signed log.

*Is Pending a problem?* Not for a short time after an event appears. Its index lies beyond the newest published checkpoint. The `run` command remembers the event, verifies it once a checkpoint covers it, and fails it if the wait exceeds 24 hours.

*How does `events FILE` handle the same case?* It has no later run to settle the question, so it waits up to a minute for a covering checkpoint. Without one, it reports the event as not yet covered and exits with status `3`. Try again later. When two attempts at least a day apart both show that event as not yet covered, escalate it as a verification failure, as you would for exit status `1`.

*Why did Not logged events leave the run passing?* They were served without `transparency_log_leaf_index`, which is expected only while the organization is not enrolled or for events recorded before its log existed. One dated after log creation, inside an enrolled period, is unexpected, so read the not-logged list yourself.